Inference requests to Claude might go on succeeding for as long as about 10 minutes with an end customer's `uprof_` ID that no longer exists. A `400` rejection comes afterward on the platforms that check the ID on each request. Meanwhile, the user profile endpoints return `404` for it. This is how things look after a Claude Platform user profile is deleted, and the rule on all platforms is to quit sending that ID.